railway-agent is one of the tools in the Railway connector, an integration listed in the Claude marketplace. It acts as a conversational bridge to Railway's own infrastructure agent and is included for complex, multi-step operations. That infrastructure agent can inspect services, diagnose failures, and apply configuration changes on the user's behalf. Destructive actions in the connector are gated behind explicit confirmation.